**I assumed that an explicit approval always wins. I put `filesystem` in `enabledMcpjsonServers`, but Claude Code still won't connect it. Why?**

Check whether the same name is listed in `disabledMcpjsonServers` in any settings file that the session loads. For servers defined in a project's `.mcp.json`, Claude Code lets rejection win. It outranks `enabledMcpjsonServers`, which approves servers by name, and it also outranks `enableAllProjectMcpServers`, which approves all of them. With these settings, `filesystem` stays rejected:

```json
{
  "enableAllProjectMcpServers": true,
  "enabledMcpjsonServers": ["filesystem"],
  "disabledMcpjsonServers": ["filesystem"]
}
```

A good place to look is `.claude/settings.local.json`, because Claude Code writes `disabledMcpjsonServers` there when you reject a server in the approval dialog.